Two developers at a publishing house disagree over one character. Omar's configuration writes their Model Context Protocol (MCP) server's address as `https://mcp.example.com/`, and Sofia's client writes it as `https://mcp.example.com`. They want a single spelling for token requests over HTTP.

The address serves as the server's canonical URI, the value that an MCP client sends in the `resource` parameter of authorization and token requests. Both spellings are technically valid absolute URIs under RFC 3986. The MCP authorization specification (version 2026-07-28) still expresses a preference: implementations SHOULD consistently use the form without the trailing slash for better interoperability.

There is one exception. The slash stays when it is semantically significant for the specific resource. On their server the slash carries no meaning, so Omar changes his configuration to `https://mcp.example.com`.